No session can be created in Claude Managed Agents until there is a container template for it to reference. A developer starting a first project therefore sets up that template before anything runs, then names it each time a session is created. Anthropic spins up containers in its own infrastructure from the template, which stays available for later sessions. The template is called an environment, and the required value that names it at session creation is `environment_id`.